Projects and Skills in the Claude apps are designed to complement each other. A project is a knowledge hub holding reference materials such as specs, meeting notes and research documents, so it provides the "what": the information Claude needs. A Skill is a folder of instructions, scripts and resources that encodes the steps of a task, so it provides the "how": the process Claude follows. Used together, the project contributes the content and the Skill contributes the method for working with it.